**I'm new on the customer success team and keep jumping into the CRM before every call. Can Claude in Slack pull that for me?**

Yes, as long as your channel has the right tool connected. Claude Tag, which is Claude in Slack, has a use case for sales and customer success called "Pull deal and account state". Claude answers account questions in the thread, prepares pre-call briefs, and produces a weekly pipeline digest. It needs Salesforce, HubSpot or Gong as a connection, which is a tool that an admin links for the channel. For your situation, the pre-call brief is the piece to try first: mention `@Claude` and ask for a brief on the account.